A high school teacher coaches a small team of students for national and international proof contests. On weekends she collects old contest problems and wants a tool built for that kind of mathematics, where an answer has to be argued step by step.

The Claude marketplace on claude.com lists a plugin for this purpose called Math Olympiad. Its listing describes it as a way to "Solve competition math (IMO, Putnam, USAMO)", naming three contests as examples of the problems it targets. The listing also says the plugin checks its work with adversarial verification, in which separate verifiers attack a proof. She can find it at https://claude.com/marketplace/plugins/math-olympiad, where the page offers an install option and a "View source" link to the plugin's source.